# `"allow"` on a marketplace plugin's MCP server

`"allow"` removes the approval prompt for a marketplace plugin's MCP server tool in Claude Desktop on 3P only if every condition holds:

* The marketplace is listed in `allowedPluginMarketplaces`.
* The session is in the Claude tab, which includes a scheduled run with nobody at the computer.
* The session is in **Manual**; in **Auto**, the safety classifier still reviews each call.
* No `"ask"` or `"blocked"` covers the tool. A wildcard `"ask"` or `"blocked"` outranks an exact `"allow"` on these servers.
* The device's own Claude Code managed settings don't replace the organization's plugin server lists.